**Q: I'm new to tools on the Claude API. How can I tell whether Claude is asking me to run something or has finished answering?**

Check the response's stop reason. When Claude asks for tools to be run, the stop reason is `tool_use`. The Claude Cookbook tutorial on Programmatic Tool Calling (November 24, 2025) shows both cases in a regular tool calling run with `claude-sonnet-4-6`. The response that requested six `get_custom_budget` calls, a mock lookup of custom travel budgets, stopped with `tool_use`, even though it opened with a text block. The later response, a single text block analyzing each engineer's Q3 travel expenses, stopped with `end_turn`. Text in a response therefore doesn't mean that Claude is done.